The `pattern` field in Claude Code's `footerLinksRegexes` setting (user or managed settings) is the regex that decides when a clickable footer badge appears. Claude Code tests every entry's `pattern` against the turn output when a turn completes, and it does so on the main thread. A slow regex therefore blocks the UI until matching finishes. Nested quantifiers like `(a+)+$` can take exponentially long on certain inputs and freeze the session. Keep each pattern linear and don't nest `+` or `*`, as in this JSON value:

```json
"pattern": "\\b(?<key>PROJ-\\d+)\\b"
```